In-house counsel using Anthropic's ai-governance-legal plugin (claude-for-legal repository) work from practice-level context only, with no per-matter separation. A private-practice user gets that separation switched on during the plugin's first-run cold-start interview, and it can also be switched on by editing the practice profile, the practice-level CLAUDE.md, at its `## Matter workspaces` section. The feature in question, disabled unless one of those two things happens, is called matter workspaces.